**Q: I've been working inside a project that I imported into Claude Desktop on 3P. If I remove that import, do I lose the project? And what about its memory notes?**

In Claude Desktop 20.24353.0 or later, clicking **Remove** on an import under **Import history** keeps a project in which you started a chat, a task, or a Code session. When **Remove** does delete a project, it deletes that project's memory notes too.

On earlier versions, if you want a project's notes gone, delete them before removing the import, because the app no longer shows them afterward. **Remove** is in **Settings > Import & export** of Claude Desktop on third-party (3P). It can't be undone, and it deletes the imported sessions plus anything you added to them.